In Claude Tag, `@Claude !restart` begins a new session, and that session rereads the messages still in Slack. The order of steps matters after an Inference hooks denial, a block by a Claude Enterprise organization's AI security server. First, the user edits the denied message, or deletes it if it is a reply. Second, the user sends the command on its own, in the place where Claude was answering: that thread, or the channel's top level.

```
@Claude !restart
```